**Where Anthropic publishes Claude's finance plugins**

A reader of Anthropic's guide to Claude for the financial industry who wants the plugins discussed there can find them on GitHub, where Anthropic releases them as open source. The guide's resource list calls this location the open-source financial services plugins repository. Instructions for installing those plugins appear separately, in the finance tutorials on Claude.com.